Registering a US A2P 10DLC brand or campaign, writing a WhatsApp template, and launching an RCS agent are three jobs that one Claude marketplace listing groups under a single plugin. The listing's wording is "Register US A2P 10DLC brands and campaigns, author WhatsApp templates, launch RCS agents". The plugin it describes is Sent, which handles SMS, WhatsApp, and RCS messaging and appears at claude.com/marketplace/plugins/sent.